**Q: I have an answer from Claude that I don't fully trust. Can I use the AI itself to review it?**

Yes. Start a new chat, give the AI the answer you are unsure about, and ask for two things: find errors in the answer, and confirm that the sources support the statements. Anthropic recommends this as a way to check for hallucinations, the errors in which an AI model makes something up.

A request in the new chat could be: "Find any errors in the answer below, and confirm whether the sources it cites support its statements." If the work is critical, go further and cross-reference the answer with trusted sources.